A wholesale distributor with a fairly large operation keeps its books in NetSuite, and the operations manager wants a report showing what each item costs to sell and what the stock on hand is worth. She wonders whether a small-business tool reaches that far.

The report-builder skill in Anthropic's Small Business plugin (GitHub repository anthropics/knowledge-work-plugins) covers it. The skill describes NetSuite as common at the larger end of the small-business segment. It pulls the same metric families that it pulls from QuickBooks, such as revenue, expenses, net income, receivables and payables aging, and cash position, through two tools: `ns_runReport` and `ns_runCustomSuiteQL`. NetSuite also adds two things to that list: item-level COGS (cost of goods sold) and inventory valuation. Those two additions are the figures the operations manager asked for.